Kwame wants his app to warn users when a connected calendar service needs them to log in. His agent uses the Claude Agent SDK, and he checks the `mcp_servers` array in the system init message, the message of type `system` and subtype `init`. The calendar's MCP (Model Context Protocol) server shows `pending` there, so his warning never fires, even though the server lacks credentials.

The init message alone can't settle the question. When it is emitted, its `mcp_servers` array may still show `pending` for a server that needs authorization. To confirm whether a server needs credentials, Kwame should poll for status: `mcpServerStatus()` in the TypeScript SDK, or `get_mcp_status()` in Python. A status of `needs-auth` means Claude Code found no sign-in it can use, and the run continues without that server's tools.